**We're estimating engineering work for a Claude API agent. How can I tell which tools cost us build and hosting effort and which don't?**

Sort each tool by where its code runs, because that sets your application's duties.

- **User-defined tools:** you write the schema (the description of the tool's inputs and outputs), run the code and return the results.
- **Anthropic-schema tools** (`memory`, `bash`, `text_editor`, `computer`, `browser`): Anthropic publishes the schema, but your application still runs the code.
- **Server-executed tools** (`web_search`, `web_fetch`, `code_execution`, `tool_search`): you enable the tool in the request, and Anthropic runs the code.

The first two groups are client-executed, so plan for execution work on your side for both of them.